On a Windows machine, the command `bash` does not always point to Git Bash. It may resolve to WSL bash, which the README of Claude Code's Ralph Loop plugin describes as often misconfigured. This mix-up is the cause that the README gives for failures of the plugin's Stop hook on Windows. That hook is the script `hooks/stop-hook.sh`, which keeps a Ralph loop repeating by intercepting exit attempts.